Luis moved his team's GitHub workflow over to the company's LLM gateway, the proxy between Claude Code and the model provider. He added the gateway key as an environment variable on the step, yet the run keeps using the old key from the original setup.

The leftover piece is the `anthropic_api_key` input. In Claude Code GitHub Actions that input overrides the `ANTHROPIC_API_KEY` variable, so it has to be removed from the action's step when routing through a gateway. If it was the step's only input, Luis removes the `with` key too. For an `x-api-key` gateway, the cleaned-up step carries only its `env` block:

```yaml
steps:
  - uses: anthropics/claude-code-action@v1
    env:
      ANTHROPIC_BASE_URL: https://llm-gateway.example.com
      ANTHROPIC_API_KEY: ${{ secrets.GATEWAY_API_KEY }}
```